Dozens of agent runs start every week at a school-timetabling vendor, and the developer keeps a side spreadsheet that matches each opaque ID to a readable label and to the repository involved.

Both details can be given when the run begins. For Claude Managed Agents, the TypeScript call `client.beta.sessions.create` takes `agent`, which points to an agent that already exists, and `environment_id`. It also accepts a `title` string, a `resources` array for attachments such as a GitHub repository, and `async_tools: { type: "enabled" }`.

```typescript
const session = await client.beta.sessions.create({
  agent: { type: "agent", id: agent.id, version: agent.version },
  environment_id: environment.id,
  async_tools: { type: "enabled" },
  title: "Code review session",
  resources: [
    {
      type: "github_repository",
      url: "https://github.com/owner/repo",
      mount_path: "/workspace/repo",
      authorization_token: process.env.GITHUB_TOKEN,
      checkout: { type: "branch", name: "main" },
    },
  ],
});
```

The `model`, `system` and `tools` settings are set on the agent object, which is created once and referenced by ID.